**Match recaps that are good but a little slow and pricey**

An amateur football league app has Claude write a recap after each match. Readers like the writing, yet the recaps take longer and cost more than the developer wants. His plan is to swap in a different model and rework the prompts over a weekend.

The effort parameter deserves a try before that. Several Claude models support it, and it trades intelligence for speed and cost within the same model. Tuning effort often works better than switching models.

Because support isn't universal, he first confirms that his model is among those that accept effort. He then starts from that model's recommended effort level instead of guessing. From there his evals, a set of test matches with known good recaps, guide each adjustment: he lowers effort and checks whether the recaps still meet his bar.